**Clarifying questions and the plan in Cowork**

Cowork, a workspace in Claude that connects to your tools, may not start on a briefing straight away. After the initial prompt, Claude may ask which channels matter most, what timeframe to cover, or how to format the briefing. It then builds a plan that can be reviewed in the sidebar. These steps help Claude run more independently and deliver something closer to finished.